To start working inside the Zoom client, a web app names the capabilities it is requesting and gives a version. The quick start in the `zoom-apps-sdk` skill, from the partner-built Zoom plugin, uses `version: '0.16'` with capabilities such as `'shareApp'`, `'getMeetingContext'`, `'getUserContext'` and `'openUrl'`. Its CDN example asks for the first three:

```javascript
let sdk = window.zoomSdk;

const configResponse = await sdk.config({
  capabilities: ['shareApp', 'getMeetingContext', 'getUserContext'],
  version: '0.16'
});
```

The awaited method that receives these settings is the Zoom Apps SDK's `config()`.